**Sending a filled-in form to the server**

Omar's client app shows a vacation form, and a user has just entered cities, dates, a budget of 3000 and 2 travelers. He needs to turn that into a request and is inclined to send the last two values as numbers.

The form represents a Model Context Protocol (MCP) prompt, a template that the user invokes. The client retrieves it with a JSON-RPC `prompts/get` request whose `params` contain the prompt `name`, an `arguments` object and `_meta`. Prompt arguments have no types, so every value travels as a string, budget and travelers included:

```json
{
  "jsonrpc": "2.0",
  "id": 4,
  "method": "prompts/get",
  "params": {
    "name": "plan-vacation",
    "arguments": {
      "origin": "New York",
      "destination": "Barcelona",
      "departureDate": "2027-06-15",
      "returnDate": "2027-06-22",
      "budget": "3000",
      "travelers": "2"
    },
    "_meta": {
      "io.modelcontextprotocol/protocolVersion": "2026-07-28",
      "io.modelcontextprotocol/clientInfo": {
        "name": "example-client",
        "version": "1.0.0"
      },
      "io.modelcontextprotocol/clientCapabilities": { "elicitation": {} }
    }
  }
}
```

The request follows protocol version 2026-07-28, as its `_meta` states.